**Q: We run our own service that signs JWTs. How do we get Anthropic to trust those signatures for Claude Platform OAuth?**

Register it through Workload Identity Federation. That's the Claude Console feature where your organization registers your identity provider so that Anthropic accepts JWTs signed with your keys. In the vocabulary of Claude Platform OAuth, which is in beta, your signing service is the identity provider: it lives in your infrastructure, signs short-lived JWTs for your back end, and publishes its public keys as a JSON Web Key Set (JWKS). The JWTs your back end sends to authenticate your OAuth app are client assertions, and `auth.claude.com` checks each against the keys registered for its issuer.